**Q: Claude Code dropped the connection to our WebSocket MCP server right after a large result, and other running calls failed too. Expected?**

Yes, if the server sent a single message over 16 MiB. When a WebSocket MCP server does that, Claude Code closes the connection, and calls in progress on that server fail. That explains why the damage went beyond the call with the large result.

The limit is per message, so whoever maintains the server should return less data in each message to stay under 16 MiB. HTTP and SSE servers have their own 16 MiB limit, where Claude Code stops reading the oversized response and that request fails.